# Empty values on a user profile and what they fail to prove

A platform that offers Enterprise Frontier Safeguards (EFS) on Claude Platform reads two things from a customer's user profile. One is the EFS status, `programs.efs`. The other is the mark, the platform's record that it found the customer eligible, which appears in `policy_attestations`. Either can look empty for reasons unrelated to Anthropic's decision about the customer.

**An empty status is not a decline.** `programs.efs` is `null` when the organization isn't set up for programs, or when the customer isn't marked as eligible. The value carries no information about whether Anthropic declined the user profile. A decline of a marked user profile normally reads `rejected`. Each SDK shows the empty value in its own way: `None` in Python and Rust, `nil` in Ruby, and `Optional.empty()` in Java. C# and Go name the field `Programs.Efs`.

**An empty attestation field is not proof that the mark is absent.** What the response contains depends on the beta sent with the request. To look for a mark, retrieve the profile with the `platform-efs-attestation-2026-11-05` beta. A response fetched without it might show `policy_attestations` as empty, so such a response can't confirm a mark. Java and PHP call the field `policyAttestations`, while C# and Go call it `PolicyAttestations`.

**An `unspecified` type is not a defect.** A mark made in the Claude Console might have the type `unspecified`. That mark still counts, so logic that discards entries of this type would report a marked customer as unmarked.

Betas affect the status as well: some betas whose names start with `user-profiles-` leave `programs` out of the response, so the status is best read from the individual profile without any of them.